**API version of Message Batch results**

The API version that applies to results from the Claude Message Batches API is set when the batch is created: results use the version of the request that created the batch. A Message Batch is a list of Messages requests submitted together and processed asynchronously, so its results are read later through a separate call. The create request is the one whose version counts.